An IT director keeps experimental features away from staff until her team has reviewed them. Some employees sign in to Claude Desktop with a Claude account, while one division uses a third-party provider, and she has heard that a new coding experiment is on its way.

A Claude Desktop notice dated 2026-12-02 announced that the experimental Code Mode was coming to the Code tab and would stay off for anyone who doesn't turn it on. To keep it off for an organization, the notice told administrators to deploy the fitting setting before computers updated. For Claude account sign-ins, that meant setting `CLAUDE_CODE_EXPERIMENTAL_CODE_MODE` to `0` in existing Claude Code managed settings, which also turns Code Mode off in the terminal. For third-party provider deployments, it meant adding `REPL` to `disabledBuiltinTools`. Her company has both arrangements, so it needed both settings.